A saved login profile that has authenticated to the Claude API without trouble may one day begin to fail, even if it was in constant use. Its refresh token has a hard expiry that activity doesn't push back. The first fix to try with the Anthropic CLI (`ant`) is therefore a new interactive sign-in, ahead of any other debugging. For a named profile, the command is `ant auth login --profile <name>`.